Every morning Oleg, who maintains an open-source library, hopes to find a session summary waiting. He added the summary command to the prompt of a cloud scheduled task, and all he gets back is a notice that he must ask for it himself.

Claude Code's `/recap` answers only the user's own input, and a prompt sent by a cloud scheduled task or another program doesn't count. Oleg should remove `/recap` from that prompt.

To get the summary, he opens the session and runs `/recap` in its terminal, the Desktop app, the mobile app, at claude.ai/code, or over Remote Control. Two programmatic routes also count as his own input: a `/recap` passed to `claude -p`, and one that his own Agent SDK application sends to a session it launched. Messages relayed from Slack, Teams, or a project thread get the notice, even when he writes them.